# Troubleshooting: sign-in messages when Claude Desktop blocks other accounts

An organization can turn on **Block other accounts after a member signs in** to keep unapproved accounts out of Claude Desktop. People using standard Claude Desktop may then report one of the messages below.

**First, know which accounts are allowed.** The block permits accounts in your organization and in each organization on your **Allowed organizations** list. One extension applies: when an account in your organization also belongs to another organization that has the same switch on, that organization and the ones on its list remain allowed wherever that account uses Claude Desktop.

| Message | Meaning | What the person can do |
|---|---|---|
| "This account is not approved by your enterprise admin" | The signed-in account belongs to no allowed organization. | Logging out is the only option. |
| "Restricted by your admin" | The organization shown in the menu is not allowed. | See the allowed-account rules above. |
| "Couldn't switch to the required organization" or "Waiting to switch to the required organization" | The app failed to move the account into one of its allowed organizations. | Wait for the automatic retry, reopen the app, or log out and sign in again. |
| "Organization not allowed on this computer" | A Code session or a task tried to start in an organization that is not allowed. | See the allowed-account rules above. |

**Check the version before diagnosing a credentials problem.** Claude Desktop versions from 4.23118.0 up to, but not including, 6.6395.0 word the last condition differently and show "Couldn't verify your sign-in". On those versions, that text can point to a Code session or task starting in a disallowed organization.